**I've always set a thinking token budget with `ThinkingConfigParamOfEnabled` in Go. After moving from Opus 4.6 to Opus 4.7, requests return a 400. Isn't the budget still the standard approach?**

Not on current models. Budget-based thinking, set in the Anthropic Go SDK with `ThinkingConfigParamOfEnabled(budgetTokens)`, is removed on Fable 5/5.1/5.2, Mythos 5/5.1/5.2, Opus 4.7+ and Sonnet 5+. The Claude API answers with a 400 if you send it to any of those models. On Opus 4.6 and Sonnet 4.6 it is deprecated rather than removed, which explains why the failure appeared with your upgrade.

Replace it with adaptive thinking, where Claude decides when and how much to reason. Set this in `MessageNewParams`, and use the `effort` parameter for cost-quality control:

```go
adaptive := anthropic.ThinkingConfigAdaptiveParam{Display: anthropic.ThinkingConfigAdaptiveDisplaySummarized}
// in MessageNewParams:
Thinking: anthropic.ThinkingConfigParamUnion{OfAdaptive: &adaptive},
```